**My understanding is that Lotte Homeshopping tried other chatbot vendors first and didn't like the results. Is that so?**

That matches what Oh Ju-young of Lotte Homeshopping said in Anthropic's case study. The Korean retailer ran tests and POCs (proofs of concept) with more than one chatbot provider before choosing Claude deployed through the messaging platform Sendbird. In Oh Ju-young's words: "We conducted tests and POCs with several chatbot providers and were quite disappointed. Sendbird's accuracy and flexibility, paired with Claude, solved the problems others couldn't." The assessment is Oh Ju-young's own, and it credits the pairing of Sendbird with Claude.